**Q: Beginner question, sorry! My Claude agent forgets everything once its context window resets. Is there an Anthropic tool for that, or is it just how things are?**

There is one: the memory tool. It gives Claude a place to write down facts and retrieve them later, so information that would otherwise be lost when the context window resets can be recovered. On the Claude API, you declare it in the `tools` array:

```json
{
  "tools": [{ "type": "memory_20250818", "name": "memory" }]
}
```

Any agent that needs to remember prior sessions can use it. A support agent can recall a customer's earlier issues, and a project assistant can track decisions made last week. Your other tools go in the same array and keep behaving as before.